`GET /v1/organizations/analytics/connectors`, the Claude API's Get Connector Usage endpoint, normalizes connector names that arrive from their various sources. "Atlassian MCP server" and "mcp-atlassian", for example, are both reported under the name "atlassian". The endpoint serves organizations on a Claude Enterprise plan and needs an API key that has the `read:analytics` scope.